`JUDGMENT:` is the prefix that marks a derived field in the extraction schema of the Claude Cookbook guide "Content policy enforcement with Claude". A derived field is a value that Claude judges, such as `depicted_person_apparent_under_25`. It travels through extraction as an ordinary schema field whose description begins with that prefix. When such a field comes back as `null`, the meaning is "genuinely can't tell" and never "didn't bother".